Getting a document signed electronically over WhatsApp, with the sending and tracking handled from Claude, is the job of a Claude marketplace plugin called RIA Sign. A user who wants signatures on a document can dispatch it for electronic signature and then check on it without leaving Claude, while the signing request itself travels by WhatsApp.